**Could text on a webpage hijack Claude while it's operating a computer?**

According to Anthropic's own warning, it can happen. The README of the Anthropic Computer Use Demo (anthropics/claude-quickstarts) states: "In some circumstances, Claude will follow commands found in content even if it conflicts with the user's instructions." The warning is not tied to one model version. As examples, it says that instructions on webpages or contained in images may override user instructions or cause Claude to make mistakes. The README calls this risk prompt injection, and it suggests taking precautions to isolate Claude from sensitive data and actions in order to avoid it.